Claude Desktop users at an insurance software vendor already log in to the company's gateway through its identity provider. Mei, the platform admin, assumes that the callback address she registered back then will also serve developers in the terminal.

It won't. Claude Code in the terminal has its own redirect URI, and the one registered for Claude Desktop doesn't work for it. An organization that manages Claude Code from the Enterprise Admin Console must register the terminal's URI when developers sign in through the identity provider to a gateway or an Amazon Bedrock proxy, or when they use in-app Workforce Identity sign-in.

Mei doesn't need a new application. At the identity provider, she opens the application registered for the same sign-in in Claude Desktop and adds the terminal's URI, whose path is `/gateway-sign-in/callback`. She keeps both URIs.